`ZOOM_REDIRECT_URI` is one of the standard `.env` keys listed in the OAuth environment variables reference of the Zoom plugin for Claude, found in the `partner-built` directory of Anthropic's `knowledge-work-plugins` repository. The reference describes its use as the authorization code callback. Its requirement is conditional: the key is marked as required for user-level OAuth. The value is found in Zoom Marketplace, in the OAuth redirect/allow list.